A new session is the last step when tools stay missing from an agent in self-hosted Claude Managed Agents after you corrected the problem and sent another message. The existing session may never regain them, because certain failures get no retry from your server. Following a `401` error, what the replacement session needs is the MCP server's credential, supplied in a vault.